**Q: Can Claude Code run with zero data retention at all?**

Yes. Claude Code is eligible for zero data retention (ZDR) through two separate offerings, and how you access Claude Code determines which one applies.

- **With API keys:** coverage comes from the Legacy ZDR (legacy zero data retention) arrangement for the Claude API. It applies when you use pay-as-you-go API keys from a Commercial organization that has that arrangement.
- **Through Claude Enterprise:** coverage comes from ZDR for Claude Code on Claude Enterprise, once Anthropic has enabled it for the organization.

Eligibility alone doesn't put either one in effect. ZDR is enabled organization by organization, so confirm that the organization you use with Claude Code has the matching offering in place.